To get a new entry as far as a pull request, an Anthropic staff member starts by checking the directory map in the root README for the right directory, making a new folder there and copying `_template/README.md` into it. Next comes every item in `_template/PREFLIGHT.md`, followed by a local run of the private repository's pre-flight scan. The pull request, written with the pull request template, is the fourth and last step. All four happen in the private source repository behind anthropics/claude-code-playground.